The button is on the page of a neighborhood tool-lending site, but clicking it does nothing yet. The volunteer maintaining the site wants members to enter with their Claude accounts and is unsure whether he has to build a login form for Claude himself.

In Sign in with Claude, a beta service, that screen belongs to Claude. His back end answers the click with a 302 redirect to the authorization endpoint, `https://auth.claude.com/oauth/authorize`. The member signs in to Claude there and approves the app. In Python, the target is the endpoint plus a query string:

```python
from urllib.parse import urlencode

AUTH = "https://auth.claude.com"


def authorize_url(params: dict) -> str:
    return f"{AUTH}/oauth/authorize?{urlencode(params)}"
```

Here `params` holds the client ID, redirect URI, scopes, `state`, `nonce` and PKCE code challenge, plus `response_type=code` and `code_challenge_method=S256`.